**Q: Is it true that OpusClip had a big software purchase planned out before its revenue team tried Claude Code?**

Yes. By September 2025, Franz-Josef Schrepf, Head of Enterprise Revenue and Partnerships, had spec'd out a go-to-market (GTM) software stack covering revenue intelligence, sales engagement, data enrichment, signal providers, and CRM middleware. Anthropic's case study says the tools combined would have cost six figures and taken months to roll out, with significant overlap between vendors. In October, Schrepf started experimenting with Claude Code. OpusClip's engineering team was already using it, but no one had yet brought it to the GTM side of the business.